An application bundle that already contains `zod` and `@modelcontextprotocol/sdk` picks up another copy of each if it imports the TypeScript Agent SDK from the package root, because that entry has them inlined. The duplication is avoided when the SDK takes both libraries from the app's `node_modules`, within the ranges listed in the SDK's `peerDependencies`. That is what `@anthropic-ai/claude-agent-sdk/core` does, available in SDK v0.3.282 or later.